Raising or lowering a Claude Tag spend limit can't be done from the page that shows spend trends, because that page only displays figures. Limits for Claude Tag (Claude in Slack) are edited on the usage page, `claude.ai/admin-settings/usage/claude-tag`. The display-only page is the Claude Tag analytics page, `claude.ai/analytics/claude-tag`, and permission to view your organization's Analytics dashboard is what lets a person open it. A link on either page takes you to the other one.